Anthropic's `claude-api` skill, an Agent Skill containing reference material for the Messages API and Claude Managed Agents (beta), treats an Anthropic SDK import as a signal to activate with no command from the developer. Two package names count: `anthropic` for Python and `@anthropic-ai/sdk` for TypeScript/JavaScript. Imports of AI SDKs from other vendors, OpenAI's for example, do not activate the skill.

```python
import anthropic
```